# Choosing a component in Jotform's Survey Builder plugin for Claude

Survey Builder, Jotform Inc.'s plugin for Claude, includes six components: `create-survey`, `edit-survey`, `find-surveys`, `share-survey`, `show-survey` and `survey-results`. Several of them handle neighboring jobs, and their descriptions point from one to another. The questions below sort out the five that deal with the survey itself rather than its responses.

**Does the survey exist yet?**
If it is still only an idea, `create-survey` turns that idea into a new styled survey. An existing survey is handled by `edit-survey` instead.

**Is the change about content or appearance?**
Changes to a survey's questions, their order or the design belong to `edit-survey`.

**Is the goal to publish or close the survey?**
Publishing and closing are not editing jobs. Both go through `share-survey`, which manages survey collection, including publication.

**Has the survey been located?**
To browse survey forms or to find one, use `find-surveys`. After one has been selected, `show-survey` previews it.

**Is a look at the survey enough?**
A preview from `show-survey` covers one survey and makes no changes to it.

**Is a link for respondents needed?**
The live link comes from `share-survey`, which shares the checked respondent link. It does not come from `show-survey`, whose job is the preview.